**What tools are for in the Claude Messages API (beta)**

Tools, defined in the `tools` parameter of `POST /v1/messages`, serve two purposes. The first is workflows in which client-side tools and functions get run: the response supplies an input in a `tool_use` block and the application executes the function. The second is more general. Any time a developer wants the requested model to produce output in a particular JSON structure, a tool can be used, since each definition's `input_schema` is a JSON Schema for the `input` that the model generates.